The web interface for a Claude Code cloud session lets the user monitor progress and provide guidance if needed. A cloud session runs on cloud infrastructure with code from a GitHub repository. Once its environment is ready, Claude begins the task: it reads the code, makes changes, writes tests and runs commands to verify the work.